Subagent reports in Claude Managed Agents multiagent sessions (beta) are delivered later than the spawn that requested them. When the coordinator agent spawns a subagent, an agent running in its own thread, the spawn returns immediately and carries no result. The report arrives in a later coordinator turn. A coordinator that sends a module to a test writer, for example, learns whether the tests passed only in one of those subsequent turns.